**A session that never starts after a slow download**

A very slow repository download stops a Claude Code cloud session before it begins. In a self-hosted environment, the public beta on Team and Enterprise plans where sessions run on runners in your own network, both a new clone and a fetch into an existing clone are subject to a time limit. Exceeding it ends in a failed session start. That limit, the runner's timeout for long clones and fetches, is 30 minutes.